An engineering director at a logistics company has noticed something odd. Since his developers started using coding agents, changes get written quickly but then sit waiting for review and sign-off. He wonders whether the makers of those agents have hit the same wall.

Anthropic described that very problem when it announced Claude Ship on November 23, 2026. Most teams want a person to approve every change, it said, which is easy to keep up with when people write every line. Many developers now build with agents, however. On the Claude Code team, Anthropic said, Claude writes most of the code, and the team wanted everything after the pull request to move that fast too. That is why it built Claude Ship, which reviews, fixes, and makes approval decisions on pull requests. Anthropic's stated goal is to "ship code as fast as teams write it."